Whether a Claude Cowork scheduled task fires while the laptop sleeps depends on where it runs. If it uses a folder or has **Require this computer** turned on, it needs an awake computer with Claude Desktop open. If it needs only connectors and files saved to the person's Claude account, it can stay on schedule with the computer asleep or the app closed by running in the cloud. Either way, a scheduled task gets its own session, with results to review as for any other task.